A nonprofit board member doubts the promises made about AI and wonders whether anyone who leads technology in aid work shares that doubt. Kristy Crabtree, global lead of technology for programs at the International Rescue Committee (IRC), does. In a Q&A with Anthropic about the IRC's Claude pilot in Burkina Faso, she is introduced as someone who calls herself an AI skeptic.

Crabtree said she is excited about new technology but starts from a place of caution. Her approach to any of these tools is "Prove it to me," and she does not go in thinking, "This is going to save us all." What changed her mind, by her account, was evidence: "I needed to see the actual impact on our work for myself, and that's what convinced me."